**Keeping certificate repair working behind a TLS-inspecting proxy**

Claude Code has an automatic certificate repair for use behind a proxy that inspects TLS traffic. In version 2.1.319, dated November 6, 2026, the repair stopped running for setups whose sole proxy variable was `ALL_PROXY`. Users in that position should switch to the `HTTPS_PROXY` variable and give it the proxy's URL in its http:// form.